Switching a toggle on after the fact may not give earlier requests a Transcript. In an Enterprise Frontier Safeguards workspace (a beta feature) on Claude Models on Google Cloud (Anthropic managed), traffic that went out while it was off might remain without one. So the check belongs ahead of your first request, and the toggle should stay on from then on. You'll find it in the Claude Console at platform.claude.com/data-controls/compliance, the Compliance page, labeled **Compliance API**.